The reading app that Kwame maintains has both a pale daytime look and a dark evening look. He is tuning a notification card and needs to see it against each before he commits to any values.

The Playground plugin for Claude Code, in the GitHub repository anthropics/claude-plugins-official, builds playgrounds, which are self-contained HTML files with controls, a live preview and a prompt to copy. The design-playground template in its playground skill addresses Kwame's need in its guidance on preview rendering. It tells Claude: "Show the preview on both light and dark backgrounds if relevant. Include a context toggle." The instruction about backgrounds carries a condition, since it applies only if relevant. For an app with two looks it plainly is relevant, so Kwame can mention both looks when he asks for the playground and check the card on each background.